**Why a lookup by URL can mislead**

Searching for a remote Model Context Protocol (MCP) server by its URL can return several listings with different metadata, headers, and template variables. Combining their configurations is a mistake, as is concluding that a common URL shows ownership or endorsement by a publisher. For this reason, software that consumes the MCP Registry (still in preview) should key each record on its server name and version.